**I count controls from the Compliance API's Security posture results exactly the way the summary line does, and my numbers still come out different from the Security posture page. Is my code broken?**

Not necessarily. Correct counting can still disagree with the page. One cause is coverage: the response of `GET /v1/compliance/organizations/{organization_id}/security_posture` leaves out some controls that the page counts, so your passed figure and your total can both be lower.

Timing is another cause. Every API request evaluates all controls afresh, and every load of the page does too, so you are comparing two separate evaluations. Somebody may change a setting after your request and before the page loads. A setting may also be unreadable in one of the two evaluations while being read successfully in the other.